Fatima's director asked how far along the engineering organization is with AI, and she needs something she can share. She also worries it will turn into a leaderboard of individual developers.

In the Champion Kit plugin for Claude Code, `/champion-kit:maturity` scores an organization on the kit's steps of AI adoption, with evidence, and writes a polished, shareable HTML report named `ai-maturity-report.html`. The plugin's instructions say to ask before writing that file.

On her worry, the Champion Kit README says the plugin never ranks people. The maturity report covers teams. When one person wants guidance, a separate command, `/champion-kit:climb`, helps them pick a next step, and that result stays between that person and Fatima.